To get a particular spreadsheet or slide template reproduced exactly in the workbook or presentation that is open right now, build a Claude skill with that Excel or PowerPoint template and enable the skill in your Claude settings. Enabled skills carry over to the Microsoft 365 add-ins. The add-ins able to load the template into the open file are Claude for Excel and Claude for PowerPoint.